**Q: Do I have to redesign my harness or rewrite the whole system prompt to get Claude Fable 5.1 to group its independent tool calls?**

Neither is needed. When Claude Fable 5.1 sends independent calls one turn at a time, which can happen in coding and computer-use loops where the next steps are implied, the fix is one sentence placed at the end of the current request:

```text
First privately list what you need next; then request every item that doesn't depend on another's result in this one response.
```

The sentence asks only for items that don't depend on another call's result, so it targets the calls that can run together. In an agent loop, include it each time you send tool results back to the model.